Say your organization uses Claude in two linked AWS accounts and one linked Google Cloud project, and it has just been approved for Anthropic's Cyber Verification Program. The program's access levels are turned on one account or project at a time. You may be asked for billing details before you can proceed, and the change may not arrive in the account right away. The controls are on the program's page in the Verification Portal, under **Access on linked accounts**.